# Review Notes on a Draft MCP Deprecation Proposal

A contributor drafted a Specification Enhancement Proposal (SEP) to deprecate a feature of the Model Context Protocol (MCP) core specification that has a published security advisory and no in-place mitigation. The draft statements and a reviewer's comments follow.

> "I am not a maintainer, so I may not be allowed to submit this."

You are allowed. Deprecations, extensions and restorations to Active can be proposed by any contributor. What the SEP needs is a sponsor, so find one.

> "Given the risk, the deprecation window is thirty days."

Thirty days is too short. An active security risk permits expedited removal, meaning a window below the usual twelve-month minimum, but the floor is ninety days, counted from the feature becoming Deprecated to its earliest removal.

> "The sponsor's agreement is enough to shorten the window."

It is not. Cutting the window needs approval from the Core Maintainers, reached under the MCP governance decision process.

> "A second SEP will record the approval."

One SEP suffices in this case, because the risk is already known and the approval can be recorded in this deprecation SEP. A short expedited-removal SEP, referencing the deprecation SEP, is for a risk that surfaces after the deprecation SEP is Final.

> "The author will delete the feature when the window ends."

Reword this. Removal belongs to the Core Maintainers, who may carry it out when preparing a release once the minimum deprecation window has elapsed.